Marcus supports a newsroom's Slack setup. An editor asks whether the model and reply behaviour Claude uses in the politics channel were set on that channel itself, and Marcus wants an identifier he can put in his answer.

He reads the channel with `anthropic_beta_claude_tag_slack_channel`, a data source in the public-beta Anthropic Terraform provider that describes a Slack channel set up for Claude Tag. Its `sources` attribute names the settings level each value comes from, and the level for the channel itself is `slack_channel`. Both `sources.model.slack_channel` and `sources.reply_mode.slack_channel` hold one read-only string, `slack_channel_id`, which is the channel's identifier and starts with `slch_`. This differs from Slack's own channel identifier, which starts with `C` or `G`.

```hcl
output "reply_mode_channel_level" {
  value = data.anthropic_beta_claude_tag_slack_channel.politics.sources.reply_mode.slack_channel
}
```

Here `politics` is the name Marcus gave his data block.